**Q: Our watchdog kills any Claude stream that stops sending events, and it keeps firing since we added web fetch. Is the connection dropping?**

Check where the silence falls before blaming the connection. When a Messages API response that uses Claude's web fetch tool is streamed, a pause during content retrieval is a normal part of the stream. It comes at a specific point: after the `content_block_delta` of type `input_json_delta` that carries the fetch URL, and before the `content_block_start` that carries the `web_fetch_tool_result` block.

If your watchdog fires in that window, it is probably reacting to the fetch running. Make the client tolerate a gap once it has seen a `server_tool_use` block named `web_fetch` and its URL. After the result block arrives, Claude's response continues on the same stream.